# Design note: where `reuse` and `findings` loosen a Claude Approvals policy

Two rule keys in a Claude Approvals policy file (`.claude/approvals.yml`) trade strictness for convenience. `reuse` lets earlier approvals and classifier answers count after a push that changes the diff. `findings` says who may close a finding, a review thread reported by a classifier, either by resolving the thread or with `@claude approvals resolve`.

## Authors filling seats

Authors can count toward `seats`, the accounts a rule requires, without approving. When `reuse` keeps approvals, an author who counted at an earlier commit can continue to, and two of them can satisfy `seats: 2` with zero approvals. We exclude authors in the verdict and in every override of such rules:

```yaml
seats: [{ count: 2, from: [humans, "!pr/authors"] }]
```

## Approvals that outlive unrelated pushes

The presence of a `reuse` key in the policy file has a wider effect. If a push changes only files where a person's approval couldn't count, for instance files whose rules name other approvers only, that approval can still count afterward.

## Closing without fixing

Conditions can read the severity of open findings as `.severity`. People can lower it by resolving only where a rule's `findings` key lists who may close findings, and those listed can pass a failed review with no fix made. We keep the lists short.

To reserve serious findings for a small group, we write `resolution`, under `findings`, as a list of `{ if, from }` sets:

```yaml
{ if: "finding/severity >= high", from: acme/leads }
```

When the conditions read nothing but `finding/severity`, the earliest true set decides. The final set in the list omits `if`.